**Why would someone downgrade from Claude Haiku 3.5 to Claude Haiku 3?**

*Reading our git history. In February 2026 a commit swapped `claude-3-5-haiku-20241022` for `claude-3-haiku-20240307`. Isn't that backwards? The older model must have gone first.*

The order was the reverse. Claude Haiku 3.5 was deprecated on December 19, 2025 and retired on February 19, 2026. The older Claude Haiku 3 was deprecated on February 19, 2026 and was not retired until April 20, 2026. Between those two retirement dates, the older ID still worked on the Claude API and the newer one did not, so the commit bought about two months.

Both models are now retired on Anthropic-operated platforms. The recommended replacement for each is `claude-haiku-4-5-20251001` (Claude Haiku 4.5).